Claude Sonnet 5.6 runs with adaptive thinking always on. That leaves the effort parameter (`output_config.effort` in the Messages API) as the main control over how much the model thinks and what a request costs. Its default level is `medium`, one step below the default on earlier Sonnet models that support effort. Anthropic also calibrated the levels differently from those of Claude Sonnet 5.5, so a developer migrating to Claude Sonnet 5.6 should retest the effort level on real tasks.